# Choosing an installation preference for a plugin in your organization's marketplace

Owners of Claude Team and Enterprise organizations can create plugin marketplaces, which distribute curated plugins across the organization. A marketplace controls which plugins users see and use in chat, Claude Cowork, and Claude Code. For Claude Code, that control covers users who sign in with their Claude account.

A plugin can carry one of four preferences. Two questions identify the right one: should the plugin arrive automatically, and how much choice should members have?

| Goal | Preference | What members experience |
|---|---|---|
| Everyone has it, with no opt-out | **Required** | It is installed automatically, and members can't turn it off or remove it. |
| Everyone starts with it, with an opt-out | **Installed by default** | It is added automatically, and members can turn it off if they choose. |
| Interested members add it themselves | **Available to install** | It appears on the **Discover** tab. |
| Nobody sees it | **Not available** | It is hidden from members. |

**Required** and **Installed by default** both put a plugin in front of the whole organization without any action from members, and the difference is whether a member can switch it off. **Not available** suits both ends of a plugin's life: staging one that isn't ready and deprecating one that is on its way out.

When teams need different treatment, Enterprise plans add a further option. Admins can override these preferences for specific groups, so a plugin can be auto-installed for one team and hidden from everyone else.